A data engineer at a hospital registry has pulled findings out of a stack of discharge notes and now needs them in the resource format that the receiving system accepts, rather than as a table of fields. The clinical-note-extract skill, in Anthropic's anthropics/healthcare GitHub repository, covers this with an optional export of its validated extraction records as FHIR resources.

The export is not the default. The skill instructs Claude to offer it when the user names FHIR as the target. When the user says nothing about FHIR, the output stays as flat records, where each field carries its value, the verbatim span from the note and whatever validation attached. The engineer therefore needs to state that FHIR is the format wanted. The export then works from the records that have already been through validation.